Lost-and-found reports at a ferry operator are filed as schema-shaped JSON by Claude Opus 5. The engineer wants a backup model to take over when needed, and would like that backup to be newer than Claude 5.5. She sets `fallbacks: "default"` and assumes the newest model is now within reach.

It isn't. Server-side fallback, configured with `fallbacks` on the Claude API, treats a request with a structured outputs schema conservatively when that request targets Claude Mythos Preview or a model numbered 5.5 or lower. The `"default"` setting leaves the request among those earlier models. For fallback to land on a model later than Claude 5.5, a `fallbacks` entry has to name that model, for example `claude-opus-5-6`. The other route is naming the later model directly in `model`. A model alias has no more effect here than `"default"` does.